**Getting `413` while checking a marketplace zip**

More than 32 MB, measured on either the uploaded file part or the body length that the request declares, triggers a `413` during a zip-based marketplace check. There are two ways forward: shrink the zip, or check the repository by its URL instead. Shape problems give `400`: a body that is not `multipart/form-data`, an added form field, or an `archive` part that is missing, sent twice, or not sent as a file part with a file name. The endpoint behind both statuses is `validate_archive` in the Plugins API, available to Claude Enterprise organizations only.